**Q: Why does Claude ask me before using some connector tools but run others without a word?**

One reason is the permission on each tool. Every tool in a Claude connector has a setting such as **Always allow**, **Needs approval**, or **Blocked**, and Claude skips the approval question for a tool you've set to **Always allow**. A tool begins at **Needs approval**, unless its connector comes with that tool already allowed. You can change the setting under the connector's tool permissions.

Two other settings also affect prompts. If your message box has a permission mode and it's on **Auto**, Claude can use a **Needs approval** tool without asking unless an automated check flags the action as risky. On Team and Enterprise plans, Claude may still ask before using a tool that can make changes, even at **Always allow**, unless an admin allows it.